A site reliability engineer at an education nonprofit reaches Claude through Google Cloud, Anthropic managed. Hassan works with `gcloud` every day and needs to hand his manager the workspaces on one telemetry destination's list.

The List Telemetry Destination Workspaces endpoint is available there through `claude.googleapis.com`, authenticated with a gcloud access token:

```bash
curl https://claude.googleapis.com/v1/projects/$ANTHROPIC_GOOGLE_CLOUD_PROJECT/locations/global/claudeOrganization/invoke/v1/organizations/telemetry_destinations/$DESTINATION_ID/workspaces \
    -H 'anthropic-version: 2026-10-21' \
    -H "Authorization: Bearer $(gcloud auth application-default print-access-token)"
```

The URL names his project, uses the `global` location, and places the endpoint's usual path after `claudeOrganization/invoke`. The command `gcloud auth application-default print-access-token` produces the bearer token inline. Hassan sets `ANTHROPIC_GOOGLE_CLOUD_PROJECT` to his project and `DESTINATION_ID` to the destination's `tdst_...` ID. The response's `data` array holds the entries, newest first, and a non-null `next_page` tells him that another page remains.